**Q: How should I phrase the "why this deal makes sense" slide if I want to follow the pitch-agent plugin's preferred wording?**

That topic is called strategic rationale in the IB Terminology Reference, the investment banking (IB) wording file of the ib-check-deck skill in the pitch-agent plugin, found in Anthropic's GitHub repository anthropics/financial-services. Three template phrasings are preferred for it:

- "Compelling strategic fit driven by..."
- "Attractive value creation opportunity through..."
- "Synergy potential of $Xm from [specific sources]"

The first two are openings that the writer completes. The third has two placeholders, an amount written as $Xm and the specific sources of the synergies.